Building an SAP Fiori application, or modifying one, with AI assistance is the job that one entry in the Claude plugin marketplace says it serves. The entry belongs to an MCP server that supplies SAP Fiori development tools to Claude Code, and this purpose is the listing's own description. The plugin in question is the SAP Fiori MCP Server.